A colleague tells Amara, the Claude administrator at an architecture practice, that a drawing schedule has vanished. Amara exports the recent removal events to see what happened and finds the name column empty on them.

In the Claude Compliance API feed at `GET /v1/compliance/activities`, a file's deletion is recorded as `claude_file_deleted`:

```
GET /v1/compliance/activities?activity_types[]=claude_file_deleted
```

The activity identifies the file by `claude_file_id`, a required field holding a tagged ID such as "claude_file_01HX...". The `filename` field is deprecated and no longer populated, which explains the blank column.

No follow-up call fills the gap, because the name can't be looked up once the file is deleted. Amara has to work from the ID, which she can match to the `claude_file_id` on the `claude_file_uploaded` activity for the same file.